**The same value, two models, possibly different behavior**

A code reviewer sees two Claude API calls with identical thinking settings, each aimed at a different Claude model. Matching values are not enough to conclude that the calls behave alike, since the effect of each value is defined per model. The reviewer should also account for the display defaults that thinking has and for the limits that come with using it. The setting under review here is the `thinking` field, which is how the Claude API configures thinking.